Last spring Omar, who sells fleet-washing contracts, sent the same opening email to one prospect twice because he had lost track. He has no CRM and does not want a repeat.

Step 4 of the grow-pipeline skill in Anthropic's Small Business plugin runs `crm-autopilot` in log mode. It takes in every touch that was sent or drafted, with who, when, and where it sits in the sequence. It logs activity against the right contact and deal, puts a next step with a date on every open row, and surfaces the quiet prospects for the next pass.

Without a CRM, as in Omar's case, the log goes to a lightweight spreadsheet so the next run knows who was already contacted. The skill calls contacting someone twice with the same opener "a visible, avoidable mistake."